An unused-permissions report lands on the desk of a developer at a greenhouse-monitoring startup. It came from a customer with its own bucket, who wants to know why the checking role holds rights that never show up in use.

The verify role in the Enterprise Frontier Safeguards (EFS) Terraform setup file for Amazon S3 on Claude Platform has five statements for calls Anthropic did not make when the file was written. They are granted so a later use needs no update: `ReadInventoryManifests`, `ListInventoryReports`, `ReadBucketTags`, `ReadIntelligentTieringConfiguration` and `DescribeBucketKey`.

Two details help the reply. `ReadInventoryManifests` reaches only `manifest.json` and `manifest.checksum` files under `inventory/` and `safeguards-data/inventory/`. `DescribeBucketKey` allows `kms:DescribeKey` with no `kms:ViaService` condition, so it is not limited to calls through S3. The published file is for review only, and the customer runs the one from the **Connect storage** dialog box.